**`memories.list` output in the Python SDK**

`client.beta.memory_stores.memories.list` takes a memory store's ID and returns a page of results for that Claude Managed Agents store (beta). The entries are in `page.data`, each with a `type` and a `path`, and their order is stable and defined by the server.

```python
page = client.beta.memory_stores.memories.list(
    store.id,
    path_prefix="/",
)
for item in page.data:
    print(item.type, item.path)
```

Passing `path_prefix="/"` scopes the listing to the store's root directory.